**A successful save that leaves Anthropic unable to write**

Saving a workspace's storage selection can go through while Anthropic has no ability to write to the chosen Amazon S3 bucket. In the Enterprise Frontier Safeguards (EFS) beta, this can occur when you pick a customer-owned bucket after removing its IAM roles, so wait until those roles are restored. Two setups are exposed, fixed role names and Claude Platform on AWS, because there Anthropic skips the pre-save check for a bucket in **Draining** status.